**False positive on my agent, and I can't clear it**

*I have the `developer` role on self-hosted Claude Managed Agents. Risk detection flagged a harmless session. How do I get rid of the flag?*

You need someone with the `admin` role, because **Dismiss session** isn't open to `developer` or `user`. Before asking, know what the action does:

- The flag is removed for everyone in the workspace.
- The dismissal can't be undone.
- The flag comes back only if a later review flags the session again.

A dismissed session also isn't emailed and doesn't count toward automatic pause, so confirm that the session is harmless before the admin clicks.